**We have a parent organization with several linked ones. Can a single key read Plugin installation settings in a child organization?**

It can, if it is the right kind of key. On the Plugins API's List Plugin Installation Settings endpoint (Claude Enterprise only), a key with the `read:org_audit` or `read:compliance_org_data` scope that was created for all of the parent's linked organizations may name a child in the `organization_id` query parameter. Give the child's UUID or its `org_`-prefixed ID, and the endpoint reads that child instead of the organization the key was created in. The `read:compliance_org_data` scope works only while the Compliance API is enabled. Every other key may pass only its own organization's ID. A key with no organization of its own must always send `organization_id`.